To make a local Claude Code session reachable from a phone or browser, choose the command by where you are working. From a shell, you can launch a server that waits for remote connections or open an interactive session that is also available remotely:

```bash
claude remote-control     # server mode
claude --remote-control   # interactive session
```

Inside a CLI session already underway, in the VS Code extension, or in the Claude Desktop app, type `/remote-control`. Each of these routes starts Remote Control, which needs a claude.ai login on a Pro, Max, Ultra, Team, or Enterprise plan.